A new todo's title and its ID reach a Claude Agent SDK application in different messages, so the title has to wait somewhere. A pending map does the job: each `TaskCreate` input goes in under the `tool_use` block's `id`. The later `tool_result` block names that same value in `tool_use_id`. A failed result (`is_error`) or one without `task.id` discards the entry, while a good one adds the task under `task.id` with status `pending`.

```typescript
// On the assistant's tool_use block
if (block.name === "TaskCreate") {
  const input = block.input as { subject: string };
  pendingCreates.set(block.id, { subject: input.subject });
}

// On the user message's tool_result block
const create = pendingCreates.get(resultBlock.tool_use_id);
pendingCreates.delete(resultBlock.tool_use_id);
const out = message.tool_use_result as { task?: { id: string } };
if (create && !resultBlock.is_error && out?.task?.id) {
  tasks.set(out.task.id, { ...create, status: "pending" });
}
```